**`client.beta.sessions.events.stream`**

`client.beta.sessions.events.stream` opens the event stream of a Claude Managed Agents session in the Anthropic Python SDK. The stream is a server-sent event (SSE) connection, and the `with` block is what opens it. Anything sent inside that block is guaranteed to be observable. Sending before the stream is open risks losing events that fire in the race window, so the correct order is to open first and send second.

```python
with client.beta.sessions.events.stream(session.id) as stream:
    client.beta.sessions.events.send(
        session_id=session.id,
        events=[{
            "type": "user.message",
            "content": [{"type": "text", "text": "Fix the failing tests."}],
        }],
    )
    for ev in stream:
        print(ev.type)
        if ev.type == "session.status_terminated":
            break
        if ev.type == "session.status_idle" and ev.stop_reason and ev.stop_reason.type == "end_turn":
            break
```